A parish administrator named Joel knows the hall-hire agreement is somewhere among his PDFs, but the file name has slipped his mind. He wonders whether he has to track it down before asking Claude to bring it up on screen.

He does not. The `/pdf-viewer:open` command of the PDF Viewer plugin, from Anthropic's anthropics/knowledge-work-plugins repository, gives Claude two routes, depending on what the user supplies. When no path is given, Claude is told to call the `list_pdfs` tool first, which shows the available documents. Joel can therefore type the command alone and look for the agreement in the list:

```
/pdf-viewer:open
```

Next time, if he remembers the name, he can provide the file path or a URL. In that case the command tells Claude to call the `display_pdf` tool with it.